Three gaps can shut out a Claude Enterprise MCP tunnel client whose token is fine: an egress address absent from the IP allowlist, a forward proxy that blocks WebSocket upgrades, or a Tenant Restrictions list on that proxy that omits the tunnel's organization. An Owner adds the missing address, and the other two are corrected on the forward proxy. Go through every restriction in use, and skip replacing the token, whenever the client's log shows `HTTP 403 Forbidden`.